video-insights is included in the Windsor.ai for YouTube & Video plugin in the Claude marketplace, and it reports on YouTube channels through Windsor.ai. Its coverage includes daily views, watch time, average view duration, likes, comments, shares, and subscribers gained and lost. It also reports top videos by views, watch time or engagement.